A strategy director wants to compare his company's hiring with that of its rivals, including rivals whose staff describe their jobs in other languages. He wonders whether any provider covers that much ground.

Aura Intelligence works on these questions. Its platform helps clients analyze four areas: hiring trends, skills evolution, workforce dynamics and competitor benchmarks. Underneath that analysis lies the task of making sense of job titles and roles across different industries and languages. Anthropic's case study on Aura reports that, with Claude in Amazon Bedrock, the company processes and analyzes over 200 million titles and industry pairings across multiple languages. The pairing matters because the same title can signal a different level of seniority in different industries.